**Before updating to Claude Code 2.1.337 or Claude Desktop 19.9903.0**

A company may run a claude.ai or Claude Console organization with server-managed settings alongside its Enterprise Admin Console organization. Claude Code 2.1.337 and later, and standard Claude Desktop 19.9903.0 and later, limit such settings when the computer's list of allowed organizations leaves that organization out. To avoid the limits, an admin puts the second organization's ID into the list ahead of either update. The list is `allowedAdminConsoleOrgUUIDs` in the computer's managed settings.